If no search integration is connected during a trademark triage, the output should state that plainly and the work should be limited to the likelihood-of-confusion factor analysis. Where Solve Intelligence, CourtListener, Descrybe or another MCP is available, the search for similar marks should use it. Claude receives both instructions from `clearance`, the trademark first-pass skill in the IP Counsel plugin `ip-legal` of Anthropic's anthropics/claude-for-legal repository.